Month end has arrived, and a finance manager at a logistics company wants to compare what the firm paid for Zoom with how much it was used: day-to-day activity, recordings stored online and telephone use.

The Zoom Meetings API has usage and billing reports for this, which the Meetings reference in the Zoom plugin for Claude lists under its Reports tag. Each line below gives the request and its operation ID:

```
GET /report/daily             reportDaily
GET /report/cloud_recording   reportCloudRecording
GET /report/telephone         reportTelephone
GET /report/billing           getBillingReport
GET /report/billing/invoices  getBillingInvoicesReports
```

The first gets the daily usage report, the second the cloud recording usage report and the third telephone reports. The last two cover the cost side, returning billing reports and billing invoice reports. All five paths are relative to `https://api.zoom.us/v2`.